`disable_auto_updates` in a Claude apps gateway policy's `desktop` block is treated as a likely typo of `disableAutoUpdates`, so the gateway fails at boot with an error that suggests a name. A new choice in a known key's fixed list of values fails at boot too. Both failures occur even on recent versions that accept most unknown Claude Desktop keys. If the name or value is real in a newer Claude Desktop release, upgrade the gateway to the latest release; if not, correct or remove it. The correct spelling in `gateway.yaml` is:

```yaml
desktop:
  disableAutoUpdates: true
```